**Q: Is the Shortcut and Hex Opus 4.6 webinar all success stories, or do they talk about mistakes?**

It covers the rough spots as well. Under the heading "Honest lessons learned," Anthropic's webinar "Building Products on Claude Opus 4.6 — A Customer Success Story with Shortcut and Hex" has the two teams discuss what surprised them, what didn't work at first, and which decisions unlocked the most value from Claude Opus 4.6. The session also lists a Q&A with practitioners: the two product builders, Nico Christie of Shortcut and Olivia Koshy of Hex, and Anthropic team member Carly Ryan, all of whom Anthropic says work with Opus 4.6 every day.